**Does it matter where Claude Desktop's `deploymentMode` is stored if I want it to stick?**

Yes. The key, read by Claude Desktop 4.16336.0 and later, chooses between third-party only (`3p`), Claude.ai sign-in only (`1p`) and each person's choice (`any`). In an MDM profile, `3p` or `1p` blocks a move to an Admin Console organization, meaning one that configures Claude Desktop through the Admin Console. Either value also makes that profile the device's whole configuration.

In a user's own saved configuration, the user can change the value, so that location does not lock it. A bootstrap server is no alternative, because Claude Desktop ignores `deploymentMode` in its response.